**Giving Claude Code written security rules**

To give Claude Code security rules that it can consult, a team can state them explicitly in CLAUDE.md files. One line might read "No hardcoded secrets in configuration files." Another might say "API endpoints require authentication middleware," and a third "All database queries must use parameterized statements." These three examples come from Anthropic's guide "Scaling agentic coding across your organization", which recommends the approach and calls it policy-as-code enforcement.